**Programmatic tool calling in strictly sequential workflows**

Programmatic tool calling (Claude API, code execution `code_execution_20260120` or later) saves model round trips by invoking tools from a script, which makes strictly sequential workflows a weak fit. When each call depends on Claude reasoning over the previous result, the script cannot skip the round trip. Anthropic's internal evaluation on a production Claude model showed this on τ²-bench (airline, retail and telecom domains), where each turn makes one or two sequential tool calls: scores were unchanged and cost rose by roughly 8 percent.